**I resent a refresh token well inside 30 seconds and still got `invalid_grant`. I thought the window guaranteed new tokens?**

The window is narrower than that. With Linked billing in the Claude Platform OAuth beta, a refresh at `auth.claude.com` replaces the token you send, and only the first resend within 30 seconds can return a fresh pair. Two in-window cases get `invalid_grant`:

* It is the first resend, but the token was less than 30 seconds old at the moment it was replaced.
* It is a second or later resend inside the window.

In both cases the connection, meaning the record tying the customer's Claude organization to one of your user profiles, stays in place. Stop sending that token, though: once the 30 seconds pass, another send ends the connection.